Viktor Tanaka's script tried to delete a skill and got back an HTTP 400. His logs print only the status line, so he cannot see why the Claude API refused the request, and he is unsure where in the response to look.

For the Delete Skill endpoint, `DELETE /v1/skills/{skill_id}` in the Claude API's beta reference, the method-specific error code sits inside the response body, at `error.details.error_code`. That is the `error_code` field within `details`, within `error`. The codes listed for this method are `organization_on_hold` and `claude_code_key_creator_not_member`, each returned with status 400.

Viktor changes his error handling to parse the JSON body and log the value at `error.details.error_code` next to the status. He also allows for the general HTTP errors, which any Claude API method can return.